For the Claude Code assistant to take part in a group chat over the iMessage channel plugin, that chat needs its own entry in `~/.claude/channels/imessage/access.json`. The entry is keyed by the chat's GUID, which looks like `iMessage;+;chat…`, and carries a `requireMention` flag and an `allowFrom` array. With no entries at all, the assistant works in direct messages only. These entries sit inside the top-level object called `groups`.

```jsonc
// Group chats the assistant participates in. Empty object = DM-only.
"groups": {
  "iMessage;+;chat123456789012345678": {
    "requireMention": true,
    "allowFrom": []
  }
},
```